**Meeting minutes: worker setup for the build-assistant agent (Claude Managed Agents, self-hosted, beta)**

*Present:* Ines, Kofi, Wen.

**1. Current state.** Kofi reported that the prototype still matches the self-hosted sandboxes quickstart: a single `ant` CLI worker polls continuously and runs all sessions in one process. In this "in process" pattern, the worker that claims a session also executes that session's tool calls, and one working directory is shared.

**2. Isolation.** Wen wants each session to start from a clean filesystem and to have resource limits. Ines pointed to the "sandbox per session" pattern, in which a poller launches a fresh sandbox for every session it claims. It is the intended choice for stronger isolation, and it also allows network controls per session. The `ant` CLI supports it, as do the SDK workers (Python, TypeScript, Go), so this item alone doesn't force a change of worker. The team runs Kubernetes, and a Helm chart exists for this pattern.

**3. Custom tools.** The agent will get a custom tool next sprint. The `ant` CLI worker has no support for custom tools, while the Python, TypeScript and Go SDK workers do. This item does force a change.

**4. Memory stores.** Kofi asked whether memory stores were a reason to switch. Both kinds of worker support them. The difference is control: the CLI worker uses default sync settings, and the SDK workers make sync configurable. Nobody needs different settings yet, but the option comes with the move in item 3.

**Decisions.**
- Replace the CLI worker with the TypeScript SDK worker before the custom tool ships.
- Adopt one sandbox per session. Wen evaluates the Helm chart.
- Revisit memory sync settings after the switch.